**No surf summaries since Tuesday**

A surf-shop app shows beach summaries from an agent on Claude Platform. They stopped after a teammate archived an environment that looked unused, and the developer is waiting for the next Terraform run to restart them.

That run won't do it. When a run of an `anthropic_beta_deployment` fails in a way that retrying won't fix, such as when its environment or vault was archived or deleted, the API pauses the deployment. The Anthropic Terraform provider doesn't resume a paused deployment. Recovery takes three steps:

1. Check the deployment's read-only `status`, which shows `paused`, and read the reason in `paused_reason`.
2. Fix the cause, which here is the archived environment.
3. Unpause the deployment, as the Managed Agents topic "Managing deployment lifecycle" describes.